A Claude Managed Agents session gets a cache read on its first request, covering the agent's shared system prompt and tools, when another session of the same agent ran in the previous 5 minutes. Anthropic's per-chart costs for Chartography, Surge AI's chart-reading benchmark, assume this routine use. A chart run on its own costs about $0.03 USD more with Claude Opus 5 or Claude Opus 5.5 and about $0.12 USD more with Claude Fable 5.1. The costs also exclude sandbox time, which added under 1% in the August 2026 runs.